Prices in Claude Code's `/model` picker appear when Claude Code talks to the Anthropic API, directly or through an LLM gateway that proxies it. The price on a row is the price of the model that row selects. On third-party providers such as Amazon Bedrock and on the Claude apps gateway, rows show no price, because the provider or gateway determines what you pay. The price is a display label only and affects neither which model a row selects nor what your provider bills.